# Design Note: IDs In, IDs Out for Re-ranking with Claude

This note explains the data format of the Python re-ranker in the Claude Academy course "Claude with Amazon Bedrock". A re-ranker passes merged search results to Claude and gets them back ordered by relevance.

**Goal of the prompt.** The request to Claude stays clear and specific. It supplies the user's question and every document that seems relevant, and it asks for a single simple task, which is to return the most relevant documents in order of decreasing relevance.

**Input format.** Each document carries an ID next to its content, so that Claude has a short label to answer with:

```python
joined_docs = "\n".join([
    f"<document><document_id>{doc['id']}</document_id>"
    f"<document_content>{doc['content']}</document_content></document>"
    for doc in docs
])
```

Newlines separate the documents. The resulting `joined_docs` string goes into the prompt along with `query_text`, the user's question.

**Output format.** Claude answers with IDs. Producing a simple list like `["1p5g", "51n3", "ab83"]` is much faster than copying entire document sections, and that speed is the reason for the ID-based design.

**Reading the reply.** Two lines finish the function `reranker_fn`:

````python
result = chat(messages, stop_sequences=["```"])
return json.loads(result["text"])["document_ids"]
````

The first line calls a chat helper with three backticks as the stop sequence. The second treats `result["text"]` as JSON and returns the value under `document_ids`, which holds the IDs in their new order. The reply text therefore has to be a JSON object with that key for the parsing to succeed.